**A pre-check before archiving or deleting in Python**

Neither archiving nor deleting is allowed while a Claude Managed Agents (beta) session is executing, so cleanup code can look first. If the session turns out to be `running`, send a `user.interrupt` event by itself and wait for `idle` before going on. The lookup in the Python SDK is a retrieve call followed by a read of the status attribute:

```python
retrieved = client.beta.sessions.retrieve(session.id)
if retrieved.status == "running":
    print("Not ready to archive or delete")
```